Halfway through a streamed bedtime story, the text sometimes stops and the spinner never goes away. The children's reading app is written in PHP and already has a five-second timeout on its Guzzle client, so the developer expected an error.

On `createStream()` in the Claude API PHP SDK, the timeout limits only the wait for the response to start. Once the first data has arrived, it no longer applies. A stall in the middle of the stream is limited by a second Guzzle setting, `'read_timeout'`:

```php
use GuzzleHttp\Client as GuzzleClient;

$options = [
    'streamingTransporter' => new GuzzleClient([
        'timeout' => 5.0,
        'stream' => true,
        'read_timeout' => 10.0,
    ]),
];
```

Pass this array as `requestOptions: $options` on the `createStream()` call. When the read timeout fires, the error comes from the HTTP client, not from the SDK, so the app's error handling must account for an HTTP client error.